**Q: My understanding is that the firm reminder example in Anthropic's Small Business plugin just lays out the invoice details plainly instead of hinting at the problem. Is that right?**

Yes. The firm reminder example in the plugin's invoice-chase skill, written for a customer who repeatedly pays late, says the email works because it states the facts directly. It names four: the amount, the invoice number, the days overdue and the original due date. The sample email, addressed to Tom at the made-up Smith LLC, covers all four right after the greeting: "Invoice #1038 for USD 450 is now 47 days past due. The original due date was March 11." The request for payment comes only after those two sentences.